**Got a `slir_` ID. How do I check the status of just that one?**

That ID belongs to a spend limit increase request, which a Claude Enterprise member creates by clicking **Request more usage** in claude.ai. Fetch it alone with the Spend Limits API endpoint `GET /v1/organizations/spend_limit_increase_requests/{id}`, using an Enterprise Admin API key that has the `read:spend_limits` scope. The Python SDK method is `retrieve`:

```python
client = anthropic.Anthropic()

increase_request = client.beta.organization.spend_limits.increase_requests.retrieve(
    "slir_01AbCdEfGhIjKlMnOpQrSt"
)

print(f"id: {increase_request.id}")
print(f"status: {increase_request.status}")
```

The `status` will be `pending`, `approved` or `denied`. Only Claude Enterprise organizations can use this API; Claude Platform (Claude Console) organizations cannot.